A research nurse new to trials wants to know how often to check participants for health problems and how long to keep watching one that lingers. Section 8.3.4, as laid out in Anthropic's clinical trial protocol skill, names four routes for finding adverse events (AEs). They are assessed at each study visit on the Schedule of Activities. Participants are told to report new symptoms immediately between visits. The investigator asks, "Have you had any health problems since your last visit?" Symptoms that participants volunteer also count. Follow-up lasts until the AE resolves, stabilizes, or is judged unlikely to resolve, as with a chronic condition. An AE still ongoing at study completion is followed until resolution or for a minimum of 30 days after the last dose. Serious adverse events are followed until resolution or stabilization.